A contractor on a small team has been asked to put live video calls inside a native Android app, and she wants Claude to have material written for that job. Her team already uses the partner-built Zoom plugin from Anthropic's `knowledge-work-plugins` GitHub repository, a Claude plugin for planning, building, and debugging Zoom integrations.

The part that fits her work is the skill named `zoom-video-sdk-android`. It lives at this path in the repository:

```
partner-built/zoom-plugin/skills/video-sdk/android/SKILL.md
```

The skill covers the Zoom Video SDK for Android native apps. Its own instruction reads: "Use this skill when building Android apps with custom real-time video sessions." Both conditions match her project, since the platform is Android and the video session is one her team designs and builds itself.